**Briefing: Regulatory and Ethical Footing for Consent in the NIH/FDA Template**

*Subject:* Section 10 of FDA-Clinical-Protocol-Template.md, an asset of the clinical-trial-protocol skill in Anthropic's anthropics/healthcare repository.

*Layout.* Section 10 is titled Supporting Documentation and Operational Considerations. Under it, 10.1 is Regulatory, Ethical, and Study Oversight Considerations. Neither heading takes text directly; content goes in the subsections, which describe the regulatory and ethical considerations and the context in which the trial is conducted. A reader looking for the study's guiding ethical principles will find them in the Statement of Compliance that opens the protocol.

*Standards.* The template uses two different verbs for the investigator who obtains and documents informed consent. The investigator "must comply" with applicable regulatory requirements (e.g., 45 CFR Part 46, 21 CFR Part 50, 21 CFR Part 56) and "should adhere" to ICH GCP, the International Conference on Harmonisation's Good Clinical Practice guidance.

*Approval.* Written approval from the Institutional Review Board (IRB) should be in hand before the trial starts. It covers the protocol, the written informed consent form(s) and any other written information that participants will receive.

*Exception.* Studies in the NIH Intramural Research Program, and no others, can satisfy Subsection 10.1.1, Informed Consent Process, with a statement referencing compliance with NIH Human Research Protections Program policies and procedures.

*Participant protections.* The customizable example text in 10.1.1.2 commits the study to signing the form and documenting the process, date included, in its source document before any study-specific procedures. Each participant gets a copy of the consent document for their records. They must be informed that participation is voluntary and that they may withdraw at any time, without prejudice, and the team emphasizes that the quality of their medical care will not suffer if they decline.